Pre-deployment evaluation of Agent Skills protects a Claude agent from three kinds of harm: a Skill that triggers incorrectly, a Skill that conflicts with other Skills, and a Skill that gives poor instructions. A Skill is a directory holding a `SKILL.md` file and any bundled resources, and any of these faults can lower the agent's performance. Enterprise admins should therefore require an evaluation of every Skill before any production deployment.